**I'm looking at Fulfil because of its Claude connector, and I assumed it tracks orders and stock while the books live in a separate accounting tool. Is that how it's set up?**

No, at least not as Fulfil describes itself. Fulfil's listing in the Claude marketplace says accounting runs in the same system as everything else. That one system handles orders from Shopify, marketplaces, wholesale and retail, along with inventory across warehouses, fulfillment, EDI (electronic data interchange), purchasing and accounting. The consequence, in the listing's words, is that "the operational record and the financial record are the same record." Fulfil is an ERP for growing e-commerce brands, and its connector lets Claude work from those records.